# Change Review: A SCIM Cutover Plan for Claude Enterprise

An IT team submitted this plan for a Claude Enterprise organization whose identity provider (IdP) connects through WorkOS. SCIM provisioning keeps members and groups in sync with the IdP. Reviewer comments follow each line.

**Plan: "Switch the provisioning mode to SCIM, then add missing people to the IdP later."**
Reverse the order. The switch triggers an immediate sync that removes every member absent from the IdP directory and adds everyone present in it. Verify that all existing members are in the directory first.

**Plan: "Configure group mappings right after the switch."**
The initial resync has to finish before group mappings are configured, so add a wait here.

**Plan: "Update a few email addresses; treat these as simple edits."**
An email update creates a new member record. The member with the old address is removed, and a new member with the new address is created.

**Plan: "Resync the sandbox organization as an isolated test."**
It won't be isolated. When multiple organizations with SCIM provisioning share a parent organization, resyncing one sets off resyncing in the others, and this includes sandbox organizations under that parent.

**Plan: "Click through any warnings."**
Remove this line. The sync preview warns when an unusually large share of members would be removed, which can reveal a misconfigured mapping. Stop and confirm that the change is intended before going on.

**Plan: "Run one manual sync while IdP changes are still processing."**
The organization will take the most recent change for each member or group. If multiple changes are queued for the same one, you may need to resync again.